Three questions separate the two budget features on Claude Platform: what is counted, who acts on the number, and what it covers. If the answers are tokens, the model pacing itself on an advisory basis, and one agentic loop, the feature is `task_budget` on the Messages API. If they are dollars, the platform enforcing a hard cap, and one session, it is the Claude Managed Agents session budget. Its amount is written in cents, where `"500"` means $5, and the final cost can pass the cap by one model request per running thread, or further with async tools.